**I'm new to memory stores. I listed my memories with the Claude API, and every one of them shows `"content": null`. Did my text get lost?**

That `null` is the default output of the listing and doesn't tell you that a memory is empty. List Memories, the beta endpoint `GET /v1/memory_stores/{memory_store_id}/memories`, has a `view` query parameter that decides whether each memory includes its `content`. The default, `basic`, sets `content` to `null`. Pass `view=full` to get the text:

```bash
curl "https://api.anthropic.com/v1/memory_stores/$MEMORY_STORE_ID/memories?view=full" \
    -H 'anthropic-version: 2026-10-21' \
    -H 'anthropic-beta: agent-memory-2026-07-22' \
    -H "Authorization: Bearer $ANTHROPIC_API_KEY"
```

The trade-off is page size: with `full`, a page holds at most 20 items, whereas `limit` can otherwise go up to 100.